A solo developer running a hobby forum wanted, in October 2024, to tag years of old posts by topic. The task was simple and her budget was small, so she looked for the cheapest Claude option for work that could be handed over in bulk.

Anthropic's October 8, 2024 announcement of the Message Batches API, which handles large volumes of queries asynchronously, described Claude 3 Haiku as its fastest, most cost-effective model, with a 200K context window. Batch pricing for Claude 3 Haiku was $0.125 per million input tokens and $0.625 per million output tokens. At those rates, tagging posts that add up to 40 million input tokens and 2 million output tokens would have cost $5 for input and $1.25 for output, a total of $6.25.